A token copied into `ANTHROPIC_AUTH_TOKEN` for Claude organization administration lasts a short time, and nothing refreshes the value in that variable. The symptom is a 401 response. Recovery with the `ant` CLI has up to two stages. Try exporting again, and if that doesn't clear the error, sign in with the identical login command as before and follow it with another export. The first stage can work alone because of `ant auth print-credentials`, which obtains a new token if the old one has expired.

```bash
# Stage 1
export ANTHROPIC_AUTH_TOKEN=$(ant auth print-credentials \
  --profile admin --access-token)

# Stage 2, if you signed in with --admin; then repeat stage 1
ant auth login --profile admin --admin
```